Strict parsing is a risk in code that reads permission results from Claude Managed Agents. A handler that fails on any policy name or reason outside its own list breaks as soon as it meets an unfamiliar one. Give such code a fallback path that tolerates the unknown value. The two fields on tool-use events that need this treatment are `evaluation.type`, which names the policy, and `reason_code`, which accompanies `ask` and `deny` under `auto`.